Every model call that an agent makes to the Claude API waits out a separate time to first token (TTFT) before any output arrives. Across a multi-turn task those waits add up, and the call count is often what matters most for latency. Two remedies follow: finish the task in fewer calls, and let calls run at overlapping times. Together they are known as agent-loop efficiency.